`application` is the `access_type` value for a new user profile when a customer applies directly to Anthropic for Enterprise Frontier Safeguards (EFS) and has no profile yet. The platform creates the profile on Claude Platform, and the field's spelling follows the tool:

| Tool | Name |
| --- | --- |
| Java, PHP | `accessType` |
| C#, Go | `AccessType` |
| CLI | `--access-type` |

A customer who serves Claude to their own customers gets two user profiles.